**Q: I'm an intern and have to describe a company's growth story on a slide. Are there ready-made sentence shapes in Anthropic's financial-services repo?**

There are three for growth narratives. They come from the IB Terminology Reference, a guide to investment banking (IB) wording in the ib-check-deck skill of the pitch-agent plugin, in the GitHub repository anthropics/financial-services:

- "Demonstrated track record of X% revenue CAGR"
- "Consistent margin expansion over [period]"
- "Proven ability to generate organic growth"

CAGR means compound annual growth rate. The first two are templates in which you supply a percentage for X or a time span for [period]. The third has no placeholder.